**Questions and answers on MCP URL mode elicitation (SEP-1036)**

URL mode elicitation lets a Model Context Protocol (MCP) server direct a user to a browser URL for an interaction that does not pass through the MCP client. These answers describe SEP-1036, created 2025-07-22. Its status is Final, and changes made to the protocol afterwards appear in the current specification instead.

*Why is there no capability just for third-party OAuth?*
The authors considered one and turned it down. URL mode elicitation is more general and supports multiple use cases, such as credentials and payments as well as external authorization.

*Does a client have to support URL mode right away?*
No. To stay compatible, a client MAY support only form mode at first, the in-band mode for structured, non-sensitive input. Servers SHOULD check the client's capabilities before sending a request for a particular mode.

*Will existing form elicitation code stop working?*
It continues to work with the addition of the `mode` parameter.

*Can a server send any URL?*
URL elicitation allows HTTPS URLs only. Clients must validate the URLs they receive to prevent Server-Side Request Forgery (SSRF), and they must show the target domain clearly to the user.

*What must a server that uses URL mode implement?*
There are three requirements. Elicitation state has to be bound to authenticated user sessions. The user's identity has to be verified at both the start and the end of a URL elicitation flow. Appropriate rate limiting has to be in place.